**Q: New owner here, and I feel a bit silly asking. Once I'm in the Claude for Government admin screens for my organization, how do I get back to the regular user side?**

Scroll to the bottom of the page. The footer of the Claude for Government organization admin portal has a **Switch to user view** link, which takes you to the user view.

People who are also tenant administrators see one more link in that same footer, **Switch to tenant view**. If you are an organization Owner or Primary Owner but not a tenant administrator, expect to see the user view link without the tenant one, since that second link is the addition for tenant administrators.